Part 2 of Anthropic's Claude Code communications kit is the tips and tricks campaign. It holds twenty messages, ready to paste into Slack or Teams, that are designed to drive feature activation after Claude Code has launched in an organization. All twenty share one pattern with four elements: a hook, the payoff, a "try it now" prompt, and a link to the docs. The body of each message is copied directly into Slack or Teams.